**Q: What does a successful test run of Sign in with Claude look like? I don't know what I should be checking for.**

Look for two things. Start a sign-in as one of the OAuth app's test users, meaning its creator or someone listed under **Test users** on the app's **Settings** tab in the Claude Console. First, Claude's approval page should show your app's name, the one you entered as **App name**. Second, the token response that your code receives should contain an `id_token`.

Use a test user's account for this, because a new app starts in testing and other accounts only get a message saying so. Sign in with Claude is a beta service, so endpoints, parameters, and behavior can change.